The weekly-prep-brief skill in the partner-built Common Room plugin lists its trigger phrases in its description. They are "weekly prep brief", "prepare my week", "what calls do I have this week" and "Monday prep". The description also says the skill triggers on any weekly planning request, so those four phrases are not the only way to start it. Once triggered, the skill has Claude build a briefing for all external calls in the next 7 days.